Handing a local dataset to an agent in Claude Managed Agents (beta) takes two calls. The developer sends the bytes to the Files API, keeps the ID that comes back, and then lists that ID as `file_id` in a resource of `type: "file"` when creating the session. This TypeScript SDK example does so for a sales spreadsheet:

```ts
const file = await client.beta.files.upload({
  file: fs.createReadStream("sales.csv"),
});

const session = await client.beta.sessions.create({
  agent: agent.id,
  environment_id: envId,
  resources: [
    { type: "file", file_id: file.id, mount_path: "/sales.csv" }
  ],
});
```